**Q: I'm new to the Claude Console and was asked to retire the tunnel that connects our agents to an internal MCP server. Where do I click?**

The action is called **Archive**. For MCP tunnels on Claude Platform (the research preview feature that routes traffic to MCP servers in a private network), the steps are:

1. Go to the MCP tunnels page at `platform.claude.com/workspaces/default/resources/mcp-tunnels`.
2. In the sidebar's workspace picker, select the workspace that holds the tunnel.
3. Open the row menu for the tunnel.
4. Select **Archive**.

You need the admin role in your organization to do this. Confirm that you have the right row first, since archiving stops the tunnel from accepting connections at once and can't be reversed.